**From an explorer URL to the TRES Finance ledger**

A URL from a blockchain explorer such as Etherscan, Polygonscan, Arbiscan, Basescan, Snowtrace or BscScan can be the starting point for getting a transaction into the TRES Finance ledger. A user working in Claude Code provides the link, and the transaction is added by a skill from the TRES Finance Plugin. That skill is named `tres-explorer-tx-to-ledger`.